**I put `"CLAUDE_CONFIG_DIR": "~/.claude-work"` in my project's settings file to move Claude Code's config, and nothing moved. What did I get wrong?**

Two things. First, `CLAUDE_CONFIG_DIR` is ignored in project and local settings. Set it in your shell, user settings, or managed settings. Second, a settings file needs an absolute path, because no shell processes those values and `~` stays as typed. In user settings, write:

```json
{
  "env": {
    "CLAUDE_CONFIG_DIR": "/home/you/.claude-work"
  }
}
```

The variable overrides Claude Code's configuration directory, which defaults to `~/.claude`. All settings, session history, and plugins are stored under the path you choose.